Late on the last day of close, a controller at a software firm receives a large accrual from a junior preparer. It balances and the accounts look right, but he wonders what else he ought to confirm before signing.

The journal-entry-prep skill in Anthropic's finance plugin has a review checklist with several items that apply here. The reviewer checks that auto-reversal is set appropriately, since accruals should reverse; the skill warns elsewhere that an accrual not set to auto-reverse causes double-counting. The reviewer verifies that the amount is within the preparer's authority level, which matters when a junior employee submits a big figure. The entry must not duplicate one that already exists. And unusual or large amounts must be explained and justified, so the controller should expect an explanation for the size of this one.